**Enforcing a limit instead of just stating it**

A travel product built on Claude Platform lets customers type free-form questions and is meant to answer only about their own bookings. Its instructions are open-ended even with a system prompt added, so non-promptable status, which requires reliably limited instructions or output, rests on the output side. Telling Claude in the system prompt to stick to bookings is insufficient alone, because the restriction has to be enforced by the product. The controls that do this enforcing are called guardrails. If you're unsure whether yours qualify, contact your Anthropic account team before launch and treat the offering as promptable until they answer.